**Decision guide: will Claude API prompt caching save money for this app?**

Prompt caching stores the opening part of a request, called the prefix, which runs from the start of the request through the block marked with `cache_control`. It suits apps that repeat long text, such as a support app that sends a 3,000-token returns policy with each short question. Requests that read the cache are processed more quickly and pay less for the prefix tokens. Three questions decide whether it is worthwhile.

**Is the prefix long enough?** The minimum depends on the model. Claude Opus 5.5 needs 512 tokens, while some older models need as many as 4,096. A shorter prefix is simply not cached: Claude answers as usual, and `cache_creation_input_tokens` and `cache_read_input_tokens` in the response's `usage` field both show 0.

**Will the prefix be sent more than once?** Writing to the cache costs 25% more than normal input. Reading is cheap, at a rate that depends on the model:

| Model | Cache read, as a share of normal input price |
|---|---|
| Most models | 10% |
| Claude Opus 5.5, Claude Sonnet 5.5 | 5% |
| Claude Fable 5.2, Claude Fable 5.1 | 2.5% |

A single read already saves money overall, and each additional read saves more. A prefix that is sent only once pays the write surcharge and saves nothing.

**Will the next request come within five minutes?** By default, the cache expires five minutes after the start of the latest request that used it, and each read restarts the clock. If requests are always spaced more than five minutes apart, each one writes the prefix again.

Use caching when all three answers are yes.